Project tags are a beta feature on Claude Enterprise for labeling projects, with cost codes as Anthropic's example. The member who created a new Claude project can add tags to it, with some limits. According to the November 30, 2026 announcement of the redesigned projects, projects that are upgraded after November 30 keep their tags.